`partialJSON` is the property of an `InputJSONDelta` in the Claude PHP SDK that exposes tool input while a response is still streaming. An `InputJSONDelta` is the kind of delta, or incremental update, that carries a piece of tool input. The spelling matters: `JSON` is written in capitals. Inside the loop over a `createStream()` result, it is read from the event's delta:

```php
// when $event->delta is an InputJSONDelta
echo $event->delta->partialJSON;
```